To write down a brand voice attribute, a team records four things: its practical meaning, a common misreading that should be avoided, a sample sentence showing the attribute and a sample sentence breaking it. The labels for these, in order, are "We are", "We are not", "This sounds like" and "This does NOT sound like". This template is the one used by the brand-review skill in the Marketing plugin from Anthropic's knowledge-work-plugins repository, and it applies to every attribute chosen.